# Reading the logs: three entries from a first day on Claude Haiku 5.5

A sentiment-tagging service switched from Claude Haiku 4.5 to Claude Haiku 5.5 through the Claude API. Each entry below is described with its likely explanation.

**Entry 1: the request fails, and its body includes `temperature`.** Sampling parameters can produce an error on Claude Haiku 5.5. That covers `top_p` and `top_k` too, so all three should be omitted.

**Entry 2: the stored tag is blank, though the full response holds an answer.** The service saved the first content block, which was a `thinking` block. Adaptive thinking is on by default for Claude Haiku 5.5, so one or more such blocks can lead a response whose request never mentioned thinking. The block also showed no reasoning, because thinking text is left out unless `thinking.display` is `"summarized"`. Selection should use `type`, as in this Python line over a list of block dictionaries:

```python
answer_blocks = [b for b in blocks if b["type"] != "thinking"]
```

**Entry 3: a `thinking` block, then nothing.** The service kept a small `max_tokens` sized for a one-word tag. Claude Haiku 5.5 accepts the old value, but thinking tokens count toward it, so a low limit can be used up before any text appears. Revisit the limit.

One engineer proposed `thinking: {"type": "disabled"}` in response to entries 2 and 3. That setting turns thinking off on Claude Haiku 5.5 at `high` effort or below. If the underlying goal is speed or cost, adjusting `effort` is the better way to trade those against response quality.